Before a contractor leaves, the operations developer at a recipe app needs to know which Claude integrations will break. Her offboarding checklist assumes that all keys tied to a person behave alike, and in a Claude Console organization they do not.

Removing a member, which the Admin API can automate, affects each API key according to its type:

| Key type | When the user is removed |
| --- | --- |
| Personal key | Stops working |
| Service account key | Keeps working after its creator leaves; stops if the service account is archived |
| Workspace API key | Keeps working |
| Key in the Claude Code workspace | Bound to the member who created it; stops working |

A service account is a non-human identity with an ID such as `svac_...`. Her checklist should sort the contractor's keys by type first: the ones that stop need replacements created in the Claude Console, and the ones that survive need a separate review.